Markdown and JSON are the two output formats that the mcp-builder skill's Node/TypeScript MCP Server Implementation Guide (SDK v2) defines for MCP tools. Markdown output is readable text for the model. It uses headers and lists, writes dates in human-readable form, shows display names with their IDs in parentheses, and leaves out verbose metadata. JSON output is meant for programmatic use: it carries the complete data and keeps field names consistent.